Your privacy policy and your own terms have a fixed place in connector sign-up with Claude (beta): they're presented before a new account is created. This applies when the person who signed in with Claude has no account with your product, after lookups by `sub` and email address found none. Offering sign-up with Claude also means planning for people who later lose access to Claude, as they have no password with you.